Teo wanted Claude to open an artifact that a designer had shared and copy its layout into his web app. In his coding session, Claude could not use the page through the app's browser.

His organization has zero data retention for Claude Code, and that condition explains it. Claude Desktop v6.28899.2 (2026-11-19) changed the built-in browser so that Claude can't use claude.ai or artifact pages in Code sessions at organizations with zero data retention for Claude Code. The restriction names those two kinds of pages: claude.ai and artifact pages. It doesn't apply to third-party deployments of Claude Desktop. Teo needs to give Claude the layout details some way other than pointing the built-in browser at the artifact.